Why might the same Claude model cost a tenth more on one cloud endpoint than on another? With Claude Opus 4.5, Claude Sonnet 4.5, Claude Haiku 4.5 and the models after them, Amazon Bedrock and Claude Models on Google Cloud (Google managed) price by endpoint type. Global endpoints set the baseline, and regional and multi-region endpoints carry a 10 percent premium over it. Calls made directly to the first-party Claude API run globally unless you choose otherwise, and data residency there is priced under its own terms.